A campground-reservation vendor is drafting a proposal with four unrelated asks: a camper chat assistant, background agents for site assignments, coding help for engineers, and usage reports for finance. The CTO suspects this means four separate evaluations.

One offering spans all of them. Claude Models on Google Cloud (Anthropic managed) is the Claude API, run by Anthropic and reached through a Google Cloud project, and its features fall into four groups:

- **Messages API features** (model capabilities, tools, context management, files, skills) for the chat assistant.
- **Claude Managed Agents** for the background agents.
- **Claude Code**, used with the Google Cloud project, for the engineers.
- **Administration and compliance**, which includes reporting APIs, for finance.

The Models API is available as well. If the proposal needs a feature that appears in no group and isn't under "Features not supported" either, the Anthropic account representative can say whether it is available.